**`data` in the List Session Threads response**

`data` is the array that List Session Threads (`GET /v1/sessions/{session_id}/threads`) returns on the Claude API's Managed Agents beta. Its elements are `BetaManagedAgentsSessionThread` objects, the threads in the session. The primary thread comes first, and the child threads follow in the order in which they were spawned. Beside `data` the response has `next_page`, a pagination cursor that is either a string or null.